**Team memo: `/claude-api` subcommands that depend on your setup**

To: engineers building on the Claude API
Subject: why a subcommand works on one machine and not another

There are two ways to get the `claude-api` Agent Skill. It arrives bundled with Claude Code, and it is also in the open-source Anthropic skills repository (github.com/anthropics/skills) for installation in any environment supporting Agent Skills. Three subcommands carry conditions, so check this table before reporting a bug.

| Subcommand | Purpose | Condition |
| --- | --- | --- |
| `/claude-api user-profiles` | Changes code to create user profiles and attribute requests for the end customers who use Claude through a product | Part of the skill bundled with the latest version of Claude Code |
| `/claude-api customer-zdr-eligibility` | Writes code that checks which end customers are eligible for zero data retention (ZDR) | Latest version of Claude Code, with the exclusions below |
| `/claude-api managed-agents-secure` | Checks an agent's settings against the "Secure your Managed Agents deployment" guide | Part of the skill bundled with Claude Code |

The ZDR eligibility subcommand has the longest list of restrictions. Even on the latest Claude Code, it is unavailable in three cases:

1. Claude Code runs through a cloud platform.
2. Claude Code runs through a Claude apps gateway.
3. Telemetry is off.

The security check concerns Claude Managed Agents, Anthropic's hosted surface for stateful agents, which is in beta. That check is read-only: it compares the agent's settings with the guide and does not change them.

If `user-profiles` or `customer-zdr-eligibility` is missing, confirm the Claude Code version first.